Each morning a surf-report site has Claude turn buoy readings into short forecasts. The developer wants to group failed calls by status on a dashboard and has been casting the caught value to `any` to dig one out.

No cast is needed in the Claude TypeScript SDK. All of its exception classes extend `Anthropic.APIError`, and that base class has a typed `status` field. A single `instanceof` check therefore recognizes any of the SDK's exception classes and gives typed access to the status:

```typescript
try {
  await client.messages.create({
    model: "claude-opus-5-6",
    max_tokens: 16000,
    messages: [{ role: "user", content: "Summarize: swell 1.8 m, wind offshore." }],
  });
} catch (error) {
  if (error instanceof Anthropic.APIError) {
    console.error(`API error ${error.status}:`, error.message);
  }
}
```

This generic handler also matches subclasses such as `Anthropic.RateLimitError`. If the site later treats some failures separately, their branches go above this one.